Reviewing a draft for a phase 3 drug trial, a biostatistician finds one enrollment total in the recruitment pages and a different one in his own calculations. He wants to know which numbers the recruitment text should carry. In the NIH/FDA protocol template that ships with Anthropic's Clinical Trial Protocol skill (in the anthropics/healthcare repository), Section 5.5, "Strategies for Recruitment and Retention," suggests stating the target study sample size by gender, race and ethnicity, and age. It also suggests identifying the anticipated number to be screened, including women and minorities, in order to reach the target enrollment. These figures can appear in Section 5.5 or in the manual of procedures (MOP). Wherever they go, the template says they should be consistent with Section 9.2, Sample Size Determination, so his job is to reconcile the two totals until they agree.